AWS Signature Version 4 is the authentication method in the curl example for Get Session Thread (Amazon Bedrock), a beta Managed Agents endpoint of the Claude API. The `--aws-sigv4` option names the Region and `bedrock`, `--user` carries the access key ID and secret access key, and a header carries the session token.

```bash
curl https://bedrock.$AWS_REGION.amazonaws.com/anthropic/v1/sessions/$SESSION_ID/threads/$THREAD_ID \
    -H 'anthropic-version: 2026-10-21' \
    -H 'anthropic-beta: managed-agents-2026-04-01' \
    --aws-sigv4 "aws:amz:$AWS_REGION:bedrock" \
    --user "$AWS_ACCESS_KEY_ID:$AWS_SECRET_ACCESS_KEY" \
    -H "x-amz-security-token: $AWS_SESSION_TOKEN"
```